**How can I tell when my Claude batch job is finished?**

*I just sent my first batch to the Claude Message Batches API. The response came back right away, but it has no answers in it. What tells me it's done?*

Look at the `processing_status` field on the Message Batch object, which reports the stage that the batch has reached. A newly created batch reads `in_progress`, and the work happens asynchronously, so the creation response holds no model output. The value switches to `ended` after every request in the batch has finished processing, and at that point the results are ready to fetch. Retrieve the batch again from time to time and wait for `ended` before you read any results.